Someone who keeps docs, tables and data in Superhuman Docs and wants them available in an AI workflow can connect that service to Claude through a plugin. The Claude marketplace carries it under the name Superhuman Docs, at claude.com/marketplace/plugins/superhuman-docs, and sums it up in one line: "Create, search, update docs and tables".